A developer at a game-narrative tooling company planned a shared storage area and a review queue that her own team would run for all studio clients. Then Anthropic told the company that its clients must submit their applications to Anthropic themselves.

That message puts the company on the direct-application path for Enterprise Frontier Safeguards (EFS) on Claude Platform, and the plan has to change. When Anthropic says a platform's customers apply directly, the platform doesn't receive Anthropic's eligibility list and doesn't mark customers as eligible, so there is no approval step for it to build. Each studio must hold its own bucket and its own key, and each studio reviews its own Safety Cases. The company onboards these studios with the steps for a customer who applies to Anthropic, rather than the steps for marking.